An admin at a media company has lost track of the links that teams have set up between Claude and other systems. He wants an inventory showing how each one is set up, who added it, and who touched it most recently.

Those links are connectors, and Claude Enterprise admins can view them programmatically. Through the Admin API and the Compliance API, an admin can see how each connector in the organization is configured, who created it, and who last updated it. Those three pieces are the columns his inventory needs.

He should check two conditions first. As of Anthropic's announcement on December 9, 2026, connector visibility was in beta for Claude Enterprise, with availability varying by organization. It also excluded HIPAA-ready organizations, so an admin at such an organization could not use it.